**A secret to reveal and a certificate to generate**

When a tunnel stack does not fetch its own credentials through the Tunnels API, a person has to provide two things beyond the tunnel ID and domain. The first is a CA certificate, generated by you and registered on the tunnel. The second is a secret uncovered by clicking the eye icon on the tunnel's detail page in the Claude Console: the tunnel token. This describes deploying MCP tunnels (research preview on Claude Platform) without programmatic access.